Of the 300 test prompts for a fitness app's Claude-powered workout planner, most pass on every attempt and a few fail on every attempt. The developer wants a smaller set and plans to keep the first fifty rows.

Row order says nothing about usefulness. To trim an eval, rank the cases from the pilot (the small trial run) by signal and keep the top K. Three measures of signal apply:

- Cross-rep score variance: how much a case's score moves across repeated runs.
- Distance from the median score.
- Judge disagreement, where a model grades the outputs.

The cases kept are the discriminating ones. Cases that always pass or always fail tell you nothing from round to round. The full set still runs once on the baseline and once on the winner, and those scores are never mixed with trimmed-set scores in a comparison.